**How `BetaAnalyticsArtifactActivity` buckets are returned**

`BetaAnalyticsArtifactActivity`, the artifact-creation object in the Claude API's beta organization Analytics API, is bucketed on two axes. The first is the canonical MIME type, which has 8 values including `other`. The second is shared versus private. Together they form what the reference calls "a small finite cube", so the response contains the full set of non-empty buckets and is not a ranked or paginated list.